A museum's visitor-services manager, Olu, has a workbook with one tab per month and wants a quick look at the contents and some summary numbers. His first attempt in Python returned only January.

The `xlsx` skill in the Excel demo of Anthropic's claude-agent-sdk-demos repository recommends pandas, a Python data library, for data analysis, visualization and basic operations. Its example explains his result: `pd.read_excel` reads the first sheet by default, and `sheet_name=None` returns all sheets as a dict.

```python
import pandas as pd

df = pd.read_excel('file.xlsx')
all_sheets = pd.read_excel('file.xlsx', sheet_name=None)

df.head()
df.info()
df.describe()

df.to_excel('output.xlsx', index=False)
```

Here `df.head()` previews the data, `df.info()` gives column info, and `df.describe()` gives statistics. The last line writes the data out to a new Excel file.